**Q: We're moving to Claude Models on Google Cloud (Anthropic managed). I take it I run `ant auth login` as usual, or export an Anthropic API key?**

Neither. For Claude Models on Google Cloud (Anthropic managed), the `ant` CLI authenticates with Google Application Default Credentials, in place of the browser sign-in or an API key. Set those credentials up first.

Then give the CLI your project ID and workspace ID. As flags, they are `--google-cloud-project` and `--google-cloud-workspace-id`. As environment variables, they are:

```bash
export ANTHROPIC_GOOGLE_CLOUD_PROJECT=...
export ANTHROPIC_GOOGLE_CLOUD_WORKSPACE_ID=...
```

Replace each placeholder with your own ID. Either form works, so choose flags or variables to suit how you run the CLI.